**If I can't start Claude's answer for it anymore, how am I supposed to control the shape of the reply from C#?**

Use structured outputs. Starting the answer yourself is known as assistant prefill: a trailing `AssistantMessageParam` in the request's input. Fable 5/5.1/5.2, Mythos 5/5.1/5.2, Opus 4.6+, Sonnet 4.6+ and Claude Haiku 5.5 reject it with a 400, and structured outputs are the replacement on those models.

In the Anthropic C# SDK the setting is `OutputConfig.Format`, that is, the `Format` property of the `OutputConfig` on your request. The migration has two steps: delete the final `AssistantMessageParam` from `Messages`, then specify the output format through `OutputConfig.Format`. Leaving the prefill in place keeps the 400 on these models.